A podcast-hosting service written in Go asks Claude (`anthropic.ModelClaudeOpus5_6`) for episode titles. The request works, and the developer now needs the plain strings so that he can show them on the creator's dashboard.

The message returned by `client.Messages.New` in the Anthropic Go SDK (`/v2`) keeps the reply in `message.Content`, a series of content blocks. Text comes out through a type assertion, Go's check that a value has a particular concrete type. Each block's `AsAny()` result is asserted to be an `anthropic.TextBlock`:

```go
for _, block := range message.Content {
	if textBlock, ok := block.AsAny().(anthropic.TextBlock); ok {
		fmt.Println(textBlock.Text)
	}
}
```

When `ok` is true, the block is text and `textBlock.Text` holds what Claude wrote. Any other block is skipped by the `if`. For the dashboard, he collects those strings in place of printing them.